Kindora's MCP connector lets nonprofits access the company's funder prospecting tools directly within Claude. Kindora, co-founded by Justin Steele, builds AI-powered prospecting that helps nonprofits figure out which funders to approach, narrowing thousands of matches to a short list. The connector is the link that makes those tools available to a nonprofit working in Claude.